**Guessing a response's type from its fields**

Mei's Model Context Protocol (MCP) client decides what a server sent back by checking which fields happen to be present, and the check keeps growing fragile as servers start deferring slow calls.

SEP-2663 (created 2026-04-27), the MCP Tasks extension, provides a discriminator. A task-eligible request returns either its standard result or a `CreateTaskResult`, a handle to poll, and the `resultType` field introduced by SEP-2322 tells them apart:

```typescript
// "task" is introduced by this extension.
type ResultType = "complete" | "input_required" | "task" | string;
```

Servers MUST set `resultType` to `"task"` when returning a `CreateTaskResult`, and MUST NOT use `"task"` on any other result type. Mei can replace her guesswork with a check for `resultType === "task"`. SEP-2663 is preserved as a historical record; requirements in the current MCP specification take precedence.